**A data retention setting that blocks a program in Claude Code**

The data retention setting of a Claude Code session can determine whether a particular program is usable in that session. Under some settings it is unavailable, and Claude Code states this as `The Cyber Verification Program is not available with the data retention setting of this session`. The restriction is expressed for the current session, and the program it affects is the Cyber Verification Program.